# How to Complete the Differentiated Materials Challenge

The "Differentiated materials challenge" is an exercise in Claude Academy's "AI Fluency for K-12 Educators" course. It practices Description (telling AI clearly what you want) and Discernment (judging what it returns) on material for a real upcoming lesson.

**Step 1: Choose the material.** Pick something you need and will actually use, such as a read-aloud with discussion questions, a leveled text, a math station, a visual support, a practice set or a center activity.

**Step 2: Draft a Description prompt.** It names four things:
- the standard or learning target the material supports
- the range of learners in your room
- at least one specific accommodation need
- what students will do with the material

**Step 3: Review the output.** Share the prompt with an AI tool and apply the Discernment checklist of Ms. Okafor, the science teacher featured in the course:
- Is the content accurate for your subject area?
- Is it at the right level for your learners, with key vocabulary or concepts introduced and supported?
- Does it support what students will do with it and where the lesson needs to go?
- Would anything land badly with your specific students?

**Step 4: Revise once, concretely.** Avoid "make it better". Write something like "shorten the steps in the center directions and add a picture cue for each one", submit it, and compare the revision to the original.

**Stretch goal.** Build the revised material into a student-facing-quality lesson guide, center, project or worksheet. Include clear directions, objectives, scaffolds and a check for understanding, and keep alternating Description and Discernment until you would stand behind the result.